# How to Pick Scopes for Zoom Phone Recordings

These steps follow `granular-scopes.md`, the OAuth reference shipped with the Zoom plugin for Claude in anthropics/knowledge-work-plugins. A granular scope is the OAuth permission string that the file assigns to a Zoom API endpoint. Many Recordings scopes come in three forms: unsuffixed, ending in `:admin`, and ending in `:master`.

1. **Decide how the app finds recordings.** "Get user's recordings" is mapped to `phone:read:list_recordings` in all three forms. "Get call recordings" has a different scope, `phone:read:list_call_recordings`, and it is the one Recordings endpoint with no unsuffixed form, so only `phone:read:list_call_recordings:admin` and `phone:read:list_call_recordings:master` are listed.

2. **Add the scope for a single recording.** One string, `phone:read:call_recording`, serves both "Get recording by call ID" and "Download a phone recording". It is listed bare, with `:admin` and with `:master`.

3. **Treat transcripts separately.** "Download a phone recording transcript" is not mapped to `phone:read:call_recording`. Its scope is `phone:read:recording_transcript`, which also has `:admin` and `:master` variants.

4. **Include change scopes if the app modifies recordings.** "Update Auto Delete Field" and "Update Recording Status" both call for `phone:update:call_recording`. "Delete a call recording" calls for `phone:delete:call_recording`. Both scopes exist in all three forms.

An app that lists a user's recordings, downloads each one with its transcript, updates recording status and deletes recordings would draw these unsuffixed scopes from the file:

```
phone:read:list_recordings
phone:read:call_recording
phone:read:recording_transcript
phone:update:call_recording
phone:delete:call_recording
```